The `auth:` parameter of `ClaudeLanguageModel` sets the credential in Claude for Foundation Models, a Swift package in beta for Apple's OS 27 betas. Passing `.proxied(headers:)` routes production traffic through your own back end. Passing `.apiKey` uses a Developer API key scoped to one workspace and is meant for development:

```swift
ClaudeLanguageModel(name: .sonnet5, auth: .apiKey("YOUR_API_KEY"))
```

Replace `.apiKey` with a proxy or with App Attest (Apple's service that proves an installation is a genuine build) before release. A key inside a shipped app can be extracted by anyone and used for requests billed to your account.